Seven sections organize a science lesson plan whether it is written for K–2 or for grades 9–12. The plan opens with At a glance and Three-dimensional learning targets, continues with Unit storyline context, Vocabulary and Anticipated student ideas & misconceptions, reaches the Lesson sequence sixth, and ends with If you adapt this lesson. This shared outline is set by the science reference file of the `k12-lesson-plan-creation` skill in the GitHub repository anthropics/k12-teacher-skills.